**Post-incident review: the wrong refresh URL on a Claude Managed Agents `mcp_oauth` credential**

*An illustrative scenario using vaults (beta) and the Python SDK.*

**Background.** A vault stores one end user's third-party credentials. The team used the `mcp_oauth` type, meant for MCP servers that use OAuth 2.0, and included the optional `refresh` block so that Anthropic would renew the access token on expiry.

**Cause.** A developer filled `refresh.token_endpoint` with a URL from a different OAuth flow than the one that had issued the refresh token. Anthropic directs every refresh request to that field's URL, so all renewals went to the wrong place.

**Why an edit was impossible.** `refresh.token_endpoint` is fixed once the credential exists. The team had to create a new credential, and they could not copy the secrets out of the old one. `access_token`, `refresh_token` and `client_secret`, like `token` and `secret_value`, are write-only and are never included in API responses.

**Corrected call.**

```python
credential = client.beta.vaults.credentials.create(
    vault_id=vault.id,
    display_name="Alice's Slack",
    auth={
        "type": "mcp_oauth",
        "mcp_server_url": "https://mcp.slack.com/mcp",
        "access_token": "xoxp-...",
        "expires_at": "2099-12-31T23:59:59Z",
        "refresh": {
            "token_endpoint": "https://slack.com/api/oauth.v2.user.access",
            "client_id": "1234567890.0987654321",
            "scope": "channels:read chat:write",
            "refresh_token": "xoxe-1-...",
            "token_endpoint_auth": {
                "type": "client_secret_post",
                "client_secret": "abc123...",
            },
        },
    },
)
```

**Follow-up actions.**

1. Take `token_endpoint` from the same OAuth flow that produced `refresh_token`, and confirm it before creating the credential.
2. Match `refresh.token_endpoint_auth.type` to how the refresh call must authenticate. `client_secret_post` puts the client secret in the POST body, `client_secret_basic` sends it through HTTP Basic authentication, and `none` is for a public client.
3. Check the outer `type` in `auth` as well, since that value selects the credential type.